Upgrading structured outputs traffic past Claude 5.5 takes a deliberate edit to the request. When a Claude API request includes a schema and runs on Claude Mythos Preview or a model numbered 5.5 or lower, it reaches a later model only if the developer writes that model's name into the request. For a team leaving Claude Sonnet 5.5, the name can go in the `model` parameter:

```json
{ "model": "claude-sonnet-5-6" }
```

It can also go in an entry under `fallbacks`, the setting for server-side fallback.